Over a weekend, a freelance watchOS developer named Femi forks the Swift library his fitness app uses to reach Claude and writes a small improvement. He plans to send the patch upstream, and his client also asks what level of upkeep to expect from the library.

The library is Claude for Foundation Models (anthropics/ClaudeForFoundationModels), the beta package that lets apps use Claude through Apple's Foundation Models framework on the OS 27 releases. Its maintenance status answers both questions. The package is maintained on a best-effort basis and provided as is, and it does not accept external contributions, so Femi should not expect his patch to be merged. He can describe the problem or idea in an issue on the repository, since bug reports and feedback are welcome there. For the client, the accurate summary is best-effort maintenance, with APIs that may change before general availability.